**Quantities and prices in a Claude API cost estimate**

Every cost estimate multiplies a quantity of tokens by a price, and the two halves come from different places.

The quantity can be measured directly. The Claude API's `count_tokens` reports how many tokens a prompt or file contains and does so without running inference, so a system prompt or an attached document can be sized before any paid evaluation run.

The price is looked up, never recalled. Anthropic's current Pricing page supplies per-model rates and multipliers. Its current Cost Optimization page supplies the measured expectations for each saving technique and the recommendation for which model to start with. A rate or figure remembered from earlier work, whatever the model, does not count as a source. A careful report notes which pages were fetched and when, and cites the page beside each figure taken from it.

Prices are not always flat. Some Claude models have long context pricing, meaning the price changes with prompt length. Where a team has computed a rate for such a model from its own Usage and Cost Analytics API reports, that rate is compared with the Pricing page before it enters the estimate.

The product of quantity and price still needs an outside test. If a monthly bill is known, the estimated baseline (the cost per task before any optimization) is held up against it. When the two disagree, the usual cause is conversation history: a multi-turn exchange grows as it proceeds, and an estimate built from a single turn does not capture that growth.